# Review comments on a launch report for a Claude directory connector

A connector author drafted a report from the developer portal metrics for a newly published remote MCP server. Each draft line is followed by the reviewer's comment.

> "Publication means we're a Verified connector."

Incorrect. Published connectors in the Claude directory get the **Community** label by default.

> "The badge said Not enough data at first, so the server wasn't live."

An unpublished server shows **Not live**, and health appears only after publication. **Not enough data** says that request errors had not been measured yet; the metrics refresh daily.

> "The badge is now Healthy, so our tools never fail."

**Healthy** means request errors are 2% or less of tool calls in the last 30 days. Above 2% the badge reads **Worth a look**, and above 5% **Degraded**. Request errors take in calls rejected for authentication problems but exclude errors a tool returns in its own result, so the claim goes too far.

> "One tool and one product have no row, so nobody used them."

Low-volume data is omitted: per-tool rows under 5 calls, per-product rows under 50 calls, and time windows under 5 calls. Add a caveat that the metrics are in beta, are computed daily, and can lag by up to 24 hours.

> "We're Trending because tool usage grew."

**Trending** marks the top 10 servers by recent growth in distinct Claude accounts sending any MCP message, the count behind Directory rank. It can rise without more tool calls.